Dynamic workflows cover the majority of multi-agent jobs in the Claude Managed Agents beta. A workflow is an agent-written program that runs many agents in the background and merges their results. It fits work made of many pieces, work that can go in parallel, and long tasks that should complete sooner; audits, migrations, deep research and cross-checking are typical. State in the agent's system prompt when it should use a workflow run. Every agent in a run uses tokens, so set a session budget as well.